`failed` is the outcome evaluation result that Claude Managed Agents (beta) returns when the rubric does not apply to the deliverables. An outcome consists of a description and a rubric that a grader uses for scoring, and a contradiction between those two is one example of what produces this result. The value appears in the `result` field of the `span.outcome_evaluation_end` event, and the session transitions to `idle` afterward.